A support lead at an online training company keeps hearing that their Windows app logs the same attendee twice after a dropped connection, and that people held outside the meeting see a confusing screen. She asks engineering what to review.

The Meeting SDK Windows runbook in the Zoom plugin, a partner-built Claude plugin in Anthropic's knowledge-work-plugins repository, gives three checks for event and state handling. Meeting and session state changes should be correlated with participant identity and role. Reconnect and waiting-room transitions should be handled explicitly. Callback, promise and event handlers should be kept idempotent, meaning that running one again has no further effect, in order to avoid duplicate actions. The engineers review the attendance handler for idempotence and add explicit handling for reconnects and the waiting room.